"Where's the results page?" a contractor asks on his first day with a Claude-based bicycle repair chatbot. The repo has the eval's test questions, grader and results folder, but no HTML and no script to make it.

The team built the eval with `/claude-api build-eval`, and the lite report builder belongs to the claude-api skill, not to their repo. He can rebuild `report.html` in two steps. First, he runs any `/claude-api` command, which extracts `shared/evals/report/build-report-lite.mjs` along with the skill's guides. Second, he runs the builder against the eval's directory:

```bash
R="<base directory>/shared/evals/report"
B="$R/build-report.mjs"; [ -f "$B" ] || B="$R/build-report-lite.mjs"
node "$B" .claude/hillclimb/<flow>/
```

`<base directory>` is the "Base directory for this skill" shown when the skill loaded, and `<flow>` names the evaluated flow. The second line uses the full viewer, `build-report.mjs`, when that file exists and falls back to the lite builder otherwise.